The saving rules in the Common Room plugin's account-research skill (Anthropic's knowledge-work-plugins repository) govern every write Claude makes. Claude asks first and shows what will be written: the records, the fields and values, and any segment. Before creating a segment, it looks for an existing one with `commonroom_list_objects`. Afterward it reports what was saved and anything rejected, with the reason. Contacts and organizations in Common Room upsert, which means saving one that already exists updates it.